**One event type occasionally makes my handler return a 500. How many failed deliveries do I get before Claude Managed Agents switches off my webhook endpoint?**

No delivery count is involved. For Claude Managed Agents webhooks (beta), this kind of auto-disable depends on how long the endpoint has been failing without interruption. If deliveries fail continuously for a sustained period, the endpoint is set to `disabled` with the reason `auto-disabled after sustained delivery failures`.

A single `2xx` response resets that window, so one event that fails intermittently can't disable the endpoint. The failing event can still be lost, though: Anthropic makes up to three attempts for each endpoint and event, then drops it. That makes the 500 worth fixing even while the endpoint stays enabled.